**Q: As far as I can tell, hookify only shows reminder messages and can't really stop a command from running. Am I reading that correctly?**

That is mistaken. A rule in the hookify plugin can do one of two things when it matches. It can block the operation, which prevents execution, or it can warn, which shows the message but allows the operation. You choose by setting `action: block` or `action: warn` in the rule's frontmatter, the YAML settings at the top of its `.claude/hookify.*.local.md` file. For example, this rule is set to block:

```markdown
---
name: block-chmod-777
enabled: true
event: bash
pattern: chmod\s+777
action: block
---

Don't use chmod 777 - it's a security risk. Use specific permissions instead.
```

Changing that line to `action: warn` would show the message and let the command run.